# Reference: adjusting and accepting a plan in Claude Code

Claude Code can present a finished plan in two places, and each has its own controls. Plan mode, the permission mode for researching before editing, ends in an approval prompt. The plan sidebar is an alternative that `/plan` can open in v2.1.346 or later, and only when the session starts in fullscreen mode in a terminal of 110 columns or more.

| Goal | Plan mode's approval prompt | Sidebar, with the prompt input empty |
| :- | :- | :- |
| Change or annotate the plan | Press `Ctrl+G` and edit the plan in your default text editor before Claude proceeds. | Press `→`, pick a line with `↑` and `↓`, type a comment, and press `Enter`. |
| Start the work | Select one of the approve options. | Press `Enter`. |

In the sidebar, `Enter` therefore has two jobs. Pressed on its own in the empty input, it carries out the plan. Pressed after you have selected a line and typed, it completes your comment. Press `→` first whenever you have something to say about the plan.

The approval prompt can be extended with a setting. Enabling `showClearContextOnPlanAccept` inserts a new option at the head of the list, and choosing it both approves the plan and clears the context from the planning phase.

Accepting a plan also affects what the session is called. Claude Code generates a title from the plan's content, except when you have already given the session a name.